Does turning off your encryption key erase what a Claude Platform workspace has stored? It doesn't. The stored data isn't deleted, any read that happened earlier stands, and a small set of records was never under the key. What ends is Anthropic's decryption of the protected data, within about an hour of disabling. This describes revoking or disabling a customer-managed key (CMEK), a key held in AWS KMS, Google Cloud KMS or Azure Key Vault. Take more care with deleting that key, since deletion is irreversible.